**The Cyber Verification Program and data retention in Claude Code**

The Cyber Verification Program is not available with every data retention setting. When a Claude Code session uses a setting with which the program is unavailable, Claude Code shows:

```text
The Cyber Verification Program is not available with the data retention setting of this session
```

The message identifies the session's data retention setting as the cause. Anthropic's support article for this error is at https://support.claude.com/en/articles/14604842-real-time-cyber-safeguards-on-claude.